`scope` is not guaranteed to be present in the token request that delivers a Claude Managed Agents workload authorization grant (a short-lived agent JWT, in beta by request). When it is there, as in the form-encoded field below for `tickets:read`, the authorization server checks that the caller is allowed those scopes. When it is absent, the server checks that the caller is allowed its default scope.

```http
&scope=tickets%3Aread
```